A sheet-music store wants existing customers to attach their Claude account from the profile page. The developer's shortcut is to save the new login onto whichever store account the browser currently has open.

Sign in with Claude (beta) calls for extra steps here. Someone can trick a customer's browser into logging in to the wrong account, for example with an emailed sign-in link. If the store then saves the customer's `sub` (their identifier in the ID token) on that account, the customer's later sign-ins land there. A logged-in browser is therefore never enough reason to store the `sub`. The safe version starts from a CSRF-protected `POST` form that shows the account's verified email address, records the session's account ID on the server, and confirms before the code exchange that the same account is still logged in.